A team running on EKS that wants less configuration for Claude API authentication under Workload Identity Federation (WIF) can skip the AWS STS `GetWebIdentityToken` call. The trade-off is reach: the shorter setup is usable only from within a pod, whereas the STS route also serves Lambda, EC2, and ECS. This pod-only alternative is called the Kubernetes projected-token path.